**`<info quarter="...">` tags in combined sub-agent output**

`<info quarter="Q1">...</info>` is an example of the XML-style wrapper around each extraction in the Claude Cookbook recipe "Using Haiku as a sub-agent" (published March 13, 2024). In that Python recipe, Claude Haiku 5.5 sub-agents extract data from Apple's four quarterly statements for fiscal 2023. Every extraction shows up in the combined output inside an `info` tag, and the `quarter` attribute names the period it covers. The Q1 entry in the sample run began like this:

```
<info quarter="Q1"># Apple Inc. Earnings Extract – Q1 FY2023
...
</info>
```

The combined output is what Claude Opus 5.5 receives.